**Drop the files beta now or later?**

*While prepping our rollback from self-hosted Claude Managed Agents 0.20.0, I was going to strip the Files API beta from our clients as the very first step.*

Make it the last Files API step instead. All of this happens while 0.20.0 is still running, in this order:

1. Stop giving agents work.
2. Let sessions finish.
3. Download the outputs that you need. The old release can't serve them, so the download must come before the redeploy.
4. Have clients stop sending the `self-hosted-files-2026-12-09` beta.

Don't skip the fourth step, since the old release can refuse that beta if clients keep sending it after the rollback.